Whatever a participant's race, religion, nationality, ethnicity, age, disability, body size, personal appearance, level of experience, gender identity and expression, or sexual identity and orientation, the project promises them "a welcoming and respectful environment." This pledge appears under the heading "Our commitment" in CODE_OF_CONDUCT.md, the Code of Conduct file of anthropics/claude-for-financial-advisors. That Anthropic repository on GitHub holds a plugin that gives financial advisors ready-to-run workflows for Claude Cowork.